**Getting past the context window in legal summarization**

What happens when the text to be summarized is larger than Claude's context window? In legal work this can result from one very long document or from many related documents that must be treated together. The answer on the Claude API is to avoid sending everything at once. Smaller chunks are cut from the text, Claude summarizes each chunk separately, and those partial summaries are merged into a single summary of the whole. The merged result is a meta-summary, and the technique is meta-summarization.